`stop_details`, which carries a refusal's fields, became a union in the beta types as of version 2.24.0 (2026-12-22) of Anthropic's `ant` CLI. A union is a value that can take one of several shapes, so it can no longer be assumed to describe a refusal. Code working with the beta types has to check the type of `stop_details` first and read the refusal's fields only after that check. The change was reported for the beta types, alongside support for resumption and server timeouts.